`AnthropicCredentials.Resolve(profile: "name")` in the Anthropic C# SDK v13 returns the credentials of the named profile, and it now does so even when `ANTHROPIC_API_KEY` or `ANTHROPIC_AUTH_TOKEN` is set in the environment. This matches how a v13 Claude API client treats any credential passed in code: it uses that credential and reads neither the credential environment variables nor a profile on disk.

```csharp
AnthropicCredentials.Resolve(profile: "name")
```